How much must you fill in when creating a Claude Platform user profile for an end customer? Only one situation forces a value: a customer who buys API access from you needs `access_type` set to `passthrough`. Everything else is your choice. You may add `name` and `metadata`, plus any of seven details: `country`, `entity_type`, `account_status`, `onboarded_at`, `reference_id`, `email_hash`, and `name_hash`. Those seven are nested in the `external_user_details` object.